**The routine page banner in Claude Code cloud sessions**

A routine's page in cloud sessions gained a banner with the Claude Code 2.1.302 release of October 16, 2026. The banner says why the routine's last run didn't start. One reason it can give is that the organization reached its limit on concurrent cloud sessions, meaning the number allowed to run at the same time.